**Looking for context-edit details in the wrong place**

Looping over the content blocks of a beta Claude API reply will not reveal which context edits were applied. The Anthropic C# SDK stores that metadata on its own field of the response object, and the field may be null, so code must check before reading from it. Once present, it lists the applied edits along with a cleared-token figure for each one. The field is `ContextManagement` on `BetaMessage`.

```csharp
BetaMessage resp = await client.Beta.Messages.Create(betaParams);

if (resp.ContextManagement is { } ctx)
{
    foreach (var edit in ctx.AppliedEdits)
        Console.WriteLine($"cleared {edit.ClearedInputTokens} tokens");
}
```